# Self-check: four situations before a Claude Enterprise MCP tunnel token replacement

Each case concerns the connect token, which the tunnel client of a Claude Enterprise MCP tunnel stack reads at startup. Decide on an answer before reading the one given.

**Case 1. The tunnel's page in claude.ai has no Connect tokens section.**
That is one of the signs of an existing research preview tunnel. The others are a **Beta** badge and the label **Beta token**. Read the "Upgrading from research preview" guidance before trying to replace the token.

**Case 2. The same research preview tunnel's token has leaked.**
Ordinary replacement is the wrong procedure. Respond to the leaked credential instead, which applies even though the tunnel is a research preview tunnel.

**Case 3. An engineer wants a new token and asks who creates it and where.**
An Owner does, meaning someone with the Owner or Primary Owner role. That person goes to **Organization settings > Tunnels** in claude.ai (https://claude.ai/admin-settings/tunnels), opens the tunnel's page, and creates the token under **Connect tokens**. Since each token needs its own name, the Owner adds the date to it.

**Case 4. A tunnel has three installs on the old token. Two have been switched, and the Owner offers to revoke the old token today.**
The Owner should wait. Replacement means switching each install to the new token before the old one is revoked, and the third install would disconnect if its token were revoked now.